A request that isn't refused in a workspace with Enterprise Frontier Safeguards (EFS) turned on may still come from a user profile that Anthropic hasn't approved. Such a request remains under EFS, and the bucket of that workspace stores its safety data. Because refusal isn't guaranteed, a platform looking for unapproved profiles among its customers shouldn't rely on 400 approval errors like `storage_not_approved`.